Andre automates cloud setup for a retailer on Claude Platform on AWS. His pipeline attaches the team's own AWS KMS key to a Workspace, and he has sketched a follow-up job meant to find out later whether the key's policy was written correctly.

The answer arrives sooner than that. On Claude Platform on AWS, a customer-managed encryption key (CMEK) is validated against the Workspace at the moment it is attached through `external_key_id`. A key-policy problem is therefore reported as an error on the Update Workspace request itself, `POST /v1/organizations/workspaces/{workspace_id}` in the beta organization API.

Andre's pipeline should inspect that response and stop on failure. The endpoint's error codes appear in `error.details.error_code`, and they include `external_key_validation_failed` and `external_key_validation_timed_out`, both with HTTP status 400. On this platform the value he sends is the key's ARN, and CMEK must be enabled for the organization.